# Decision Guide: Choosing Arguments for `anthropic_beta_environments`

The `anthropic_beta_environments` data source in the Anthropic Terraform provider lists environments in its `items` attribute. The questions below match common goals to the argument or attribute that serves them.

**Do you want every environment fetched, with no cap on the count?** Omit `max_items` or give it the value 0. In both cases all items are fetched.

**Do you want a bounded result?** Set `max_items` to the largest number of items the data source should fetch.

**Should archived environments be part of the response?** Use the Boolean `include_archived`, which includes them.

**Do you need to send `managed-agents-2026-04-01` in the `anthropic-beta` header?** No action is required, because the data source always sends that value.

**Do you need other values in that header?** List them in `betas`. They are added to `managed-agents-2026-04-01` and to whatever the provider's own `betas` setting holds.

**Do you care who can see each environment?** None of the arguments concerns visibility, so read the `scope` attribute on each returned item. A value of "account" means only the owning account can see the environment, while "organization" means all accounts can see it. Those are the two available values.

For an uncapped listing that covers archived environments, the block is:

```hcl
data "anthropic_beta_environments" "everything" {
  include_archived = true
  max_items        = 0
}
```